**Is Claude for Nonprofits only for funder searches and grant reports?**

*A colleague told me those two jobs are all the fundraising side does. True?*

No. Beyond finding funders and drafting grant reports, the fundraising skills in Claude for Nonprofits, used in Claude Cowork, handle five more tasks:

- Checking your fit for a grant (/funder-and-grant-research)
- Writing a letter of inquiry or a proposal (/grant-proposal-writing)
- Preparing for a funder call and following up afterward (/donor-and-funder-relations)
- Thanking donors (/donor-and-funder-relations)
- Drafting a year-end appeal (/donor-and-funder-relations)

Each one begins the same way: describe the task to Claude and share the documents it should work from. Review whatever Claude drafts before you use it.